**Return values become what Claude reads**

Whatever a browser action in your driver returns decides the content that Claude receives for the call. In the beta browser toolset of the Python and TypeScript SDKs these actions are called members, and a driver is your subclass of `BetaAbstractBrowserToolset20260801`. Success and failure differ in one structural way. An error result comes with no state attached, while a successful one closes with a block assembled from the driver's state report. That closing block is named `browser_state`.